A theater company's box-office chatbot no longer points at the cloud bucket it used last season. The infrastructure engineer has a ticket ready to revoke outside permissions on that bucket and then delete it, since nothing seems to depend on it.

She should hold that ticket. The bucket served as customer-owned storage for Enterprise Frontier Safeguards (EFS), which is in beta on Claude Platform. When a workspace used a bucket before and none uses it now, its status is **Draining**. In that state the organization must keep the bucket and must also keep Anthropic's access to it. This applies to Amazon S3 and to Google Cloud Storage buckets alike.

She can confirm the state under **Storage destinations** on the Claude Console's Data retention page, with **Organization** selected. For an Amazon S3 bucket, the Admin API reports it as `status.type` equal to `draining`.